An analyst at a property insurer's data team opens conversation records in the company's own bucket and files a bug with the vendor of a spreadsheet-analysis agent. The records lack the agent's instructions and any description of its tools. The vendor's developer starts hunting for a truncation error.

Nothing is broken. These records are Transcripts from Enterprise Frontier Safeguards (EFS), and on Claude Platform, the Transcripts of a customer that holds its own bucket leave out four things that belong to the company providing the product:

- its system prompt
- its tool definitions
- its MCP server definitions
- its output schemas

This applies to customer buckets in Amazon S3 and in Google Cloud Storage. The developer can close the ticket with that list, and should add it to what each new customer is told when its bucket is connected.